**Where the essential-files list in `/feature-dev` comes from**

A list of essential files to read is one of five things produced when existing code is explored in the `/feature-dev` workflow. Alongside it come the entry points, given as file:line references, and an execution flow laid out step by step. The report also names the key components with their responsibilities and offers insights about the architecture. The agent that delivers this output is `code-explorer`, from Anthropic's Feature Development Plugin.